**Can't sign in to Microsoft 365 in Claude with my Live account. It never even asked which account type I wanted.**

Microsoft 365 may already be connected. Claude holds one Microsoft account at a time, so to switch, disconnect and connect again, this time choosing "Personal account." A personal account such as Live can't sign in through "Work or school account." The personal option appears on Free, Pro, Max, and Ultra plans in Claude on the web, and Team and Enterprise plans aren't shown it. If sign-in still fails, try a different browser or disable ad blockers and privacy extensions that might block the authentication popup. Clearing cookies and cache before another attempt is the remaining fix.